The `clearance` skill in the ip-legal plugin of Anthropic's claude-for-legal repository produces a first-pass trademark triage memo and saves it in one of two places. When matter workspaces are enabled and a matter is active, the memo goes to:

```
~/.claude/plugins/config/claude-for-legal/ip-legal/matters/<matter-slug>/outputs/clearance-<mark-slug>-YYYY-MM-DD.md
```

Otherwise it goes to the path below, which Claude surfaces to the user:

```
~/.claude/plugins/config/claude-for-legal/ip-legal/outputs/clearance-<mark-slug>-YYYY-MM-DD.md
```

If a matter is active, Claude also appends a one-line entry to that matter's `history.md`.